`tool_search_tool_regex` names the regex tool search tool of the Claude Messages API: it is the name the model calls and the one found in `tool_use` blocks. The tool's entry in `tools` takes a `type` of `tool_search_tool_regex_20251119` or `tool_search_tool_regex`. Optional fields on the entry are `allowed_callers`, `cache_control`, `defer_loading` and `strict`.

```json
{
  "type": "tool_search_tool_regex_20251119",
  "name": "tool_search_tool_regex"
}
```